Knowing the version number is enough to pick the right document for a Claude Fable model or a numbered Claude Mythos model, since both families share one document per version. Version 5 leads to https://www.anthropic.com/claude-fable-5-mythos-5-system-card, version 5.1 to https://www.anthropic.com/claude-fable-5-1-mythos-5-1-system-card, and version 5.2 to https://www.anthropic.com/document/claude-fable-5-2-mythos-5-2-system-card. Anthropic calls these system cards and names both models in each title, Fable first, as in Claude Fable 5.1 and Mythos 5.1 System Card.